`agent_id` is the claim on which an MCP server or gateway bases access rules for agent identity tokens, the JWTs that a self-hosted Claude Managed Agents server signs. Its value is the agent's ID in the API, such as `agent_011CYm1BLqPXpQRk5khsSXrs`. A request should pass only when an access rule allows that ID, since the author of any agent can ask for a token for the receiver's audience. A subagent needs a rule for its own ID.